An agency that builds hotel concierge bots prototypes in Python and then rewrites each bot in the language its customer uses. An engineer porting a request logger needs the one line that hands a Claude request onward.

That logger is Anthropic SDK middleware, a hook that runs around each send. The line in question calls the next handler, which is the next middleware or, for the last middleware, the step that sends with the HTTP client. Each SDK spells the call its own way:

- Python: `call_next(request)`
- TypeScript: `next(request)`
- C#: `next(request, cancellationToken)`
- Go: `next(req)`
- Java: `nextClient.execute(request, requestOptions)`
- PHP: `$next($request)`
- Ruby: `call_next.call(request)`
- Rust: `next.run(request)`

C# and Java take a second argument alongside the request. In every language, the middleware returns that call's response or a replacement for it.